**Code execution containers and prompt caching are separate**

Code execution is a server tool on the Claude API, and its container state is independent of the prompt cache. One says nothing about the other. The tool does meet caching in a different place: when a request already has at least one `cache_control` marker, the API automatically places a cache breakpoint on the server tool result, always with the default 5-minute TTL. That breakpoint concerns the cached prompt prefix, and container state remains a separate matter.